**Design note: nullable fields in strict Claude tools**

*Context.* In the Claude Messages API, strict tool use (`strict: true` on a tool definition) controls the shape of the input that Claude writes. It can't provide a fact that the user's request left out, so a schema needs a way to say that a value is absent.

*Approach.* Declare such fields nullable. In a Python Pydantic class from which the schema is generated, a license number looks like this:

```python
pe_license_number: str | None = Field(pattern=r"^PE-\d{5}$")
```

`model_json_schema()` turns it into an `anyOf`:

```json
"pe_license_number": {
  "anyOf": [
    {"pattern": "^PE-\\d{5}$", "type": "string"},
    {"type": "null"}
  ],
  "title": "Pe License Number"
}
```

The value is either a string in the required format or null. The class's `"extra": "forbid"` setting is translated as well, into `"additionalProperties": false`.

*Evidence.* A Claude Academy demo from September 2026 sent 100 requests to Claude Haiku 4.5. Of these, 28 said nothing about a license, and every one of the 28 came back with null in that field. Newer models may behave differently.

*Cost.* Nullable fields count against a limit. As of October 2026, one request can hold at most 16 parameters that use `anyOf` or a type array, and a field like `str | None` generates such a parameter. The same request can hold at most 20 strict tools and, across them, 24 optional parameters. Because the totals span all strict tools in the request, a new nullable field in one tool reduces what the others can use.

*Scope.* This design doesn't extend to programmatic tool calling, where Claude writes code that calls the tools. As of October 2026, that feature can't use strict tools.